A client service associate spends hours before each review pulling account data and relationship notes together for the advisors she supports. Her firm runs on Orion, and she asks whether that data can feed the preparation directly.

Orion says it can. In its quote in Anthropic's announcement of Claude for Financial Advisors, originally published September 14, 2026, Orion said that its plugin for Claude for Financial Advisors brings a firm's portfolio and CRM data into three kinds of work: meeting prep, follow-up drafts and pipeline review. All of it takes place within the firm's existing permissions and controls, according to Orion.

Orion's reasoning is that clients never see the work behind a good meeting but feel it when it is missing. The company said the technology handles more of the preparation in the background, so advisors walk in prepared without spending hours pulling everything together.